**Labeling a workflow run and finding its subagent transcripts**

An application built on the TypeScript Agent SDK can label a workflow run and locate its transcripts from the `WorkflowOutput` that the `Workflow` tool returns. The folder that receives subagent transcripts during execution is given in `transcriptDir`. The name that the script declares in `meta.name` comes back as `workflowName`, and a single line explaining the workflow's purpose comes back as `summary`. Any of the three can be missing, because all are optional.

```typescript
function describe(output: WorkflowOutput) {
  console.log(output.workflowName, output.summary, output.transcriptDir);
}
```